**What a document block's `source` makes citable**

The `source` field of a Claude API document block holds the document itself, and its text is the only thing Claude can cite. Three kinds of content fall outside that. The block's `title` field can't be cited, even though Claude reads it. Images can't be cited, and that includes an image inside a PDF. A scanned PDF with no text in it can't be cited either.

```python
"source": {"type": "text", "media_type": "text/plain", "data": returns_policy},  # citable text
"title": "Returns policy",  # read by Claude, not citable
```